Ingrid needs to change the arguments of a date-formatting function in her museum's ticketing site. The function is called from many places, and her plan is a find-and-replace followed by a spreadsheet of files to tick off by hand. Last time she did this, she missed a caller.

This job suits Claude Code, the agentic coding tool that edits files across a whole project. It can refactor a function, meaning restructure its code, and update every file that references it. Ingrid asks, "Refactor the date-formatting function to take a time zone, and update every file that calls it." Claude Code has direct access to her files, so it makes those edits itself. Since Claude Code might introduce a bug or misunderstand her intent, Ingrid stays in the loop and reviews the changes.